An empty repository and a two-line brief are all that a contractor for a secondhand vinyl record marketplace has: one helper for collectors browsing the app, another for the people who manage listings and stock. He would rather not begin from zero.

Claude for commerce covers both halves. It is Anthropic's open-source blueprint for a shopping agent, which customers use inside an app, and a merchant agent, which supports those running the store. The code lives at https://github.com/anthropics/commerce-agents, together with setup instructions and safety documentation.

The contractor should set the client's expectations correctly. The blueprint is a reference implementation that he forks and adapts to the marketplace. It is not a hosted service that the client subscribes to, and it is not a supported product.